**Q: Response shape when removing a workspace from a federation rule, Claude API?**

The Remove Federation Rule Workspace endpoint, `DELETE /v1/organizations/federation_rules/{federation_rule_id}/workspaces/{workspace_id}`, returns a `WorkspaceRemoveResponse` object with three fields:

- `type` is `"federation_rule_workspace_deleted"`, which is also its default value.
- `federation_rule_id` is a string holding the tagged ID of the federation rule.
- `workspace_id` is a string holding the tagged ID of the workspace named in the delete request.

The object therefore reports the two IDs involved in the removal, together with a `type` value that marks it as a federation rule workspace deletion. Getting this response requires an OAuth access token with the `org:admin` scope, as Admin API keys are not accepted.